A TypeScript deployment assistant should halt as soon as one of its build steps breaks, so that an engineer can look. At present the failure goes to Claude and the loop keeps running, which is the default of the TypeScript SDK's tool runner, the beta helper that executes Claude's tool calls.

The method `runner.generateToolResponse()` returns the tool results so they can be checked before the runner sends them. It is awaited when the stop reason is `tool_use`:

```typescript
// runner comes from client.beta.messages.toolRunner(...)
for await (const message of runner) {
  const result =
    message.stop_reason === "tool_use" ? await runner.generateToolResponse() : null;

  if (result && typeof result.content !== "string") {
    for (const block of result.content) {
      if (block.type === "tool_result" && block.is_error) {
        throw new Error(`Tool failed: ${JSON.stringify(block.content)}`);
      }
    }
  }
}
```

The code confirms that a result exists and that `content` isn't a string before iterating. Replacing the `throw` with `console.error` logs the failure and lets Claude handle it.